The billing team at a hotel chain has built a new skill for the shared guest assistant. Ravi, who wrote it, asks who has to look at it and what he must supply before release.

The ownership model in Step 5, Upkeep, of Anthropic's single-agent-loop-kit splits the work. One small central team owns the system prompt, the shared end-to-end eval and the review of anything new. Each domain team, such as billing, owns its skills and tools, names a person responsible for them, and ships an eval with each skill. One rule applies to everyone: nothing new ships without a run of the shared eval. Ravi's team therefore needs a named person and an eval for the skill, and the skill goes through the central team's review and a shared eval run.